# Decision guide: which billing or verification activity type to query

The Compliance API lists an organization's activities at `GET /v1/compliance/activities`. Choose values for the `activity_types[]` filter from the question you are asking.

| Question | Activity type |
|---|---|
| When was a new Team or Enterprise subscription created? | `subscription_started` |
| Did the plan move up, for example from Team to Enterprise? | `subscription_upgraded` |
| Was the subscription renewed? | `subscription_renewed` |
| Was a cancellation scheduled for the end of the billing period? | `subscription_cancellation_scheduled` |
| Was that scheduled cancellation reversed? | `subscription_resumed` |
| Did the contracted seat quantity change? | `subscription_quantity_updated` |
| Were seat tiers purchased or upgraded? | `seat_tiers_purchased` |
| Were scheduled seat tier downgrades called off? | `seat_tier_changes_cancelled` |

Prepaid settings come in two families. For auto-recharge on an API prepaid organization, query `prepaid_auto_recharge_updated` and `prepaid_auto_recharge_disabled`. For auto-reload of prepaid usage credit, query `prepaid_extra_usage_auto_reload_enabled`, `prepaid_extra_usage_auto_reload_disabled` and `prepaid_extra_usage_auto_reload_settings_updated`.

Questions about the organization's verification use another set. An application to a verification program is `verification_program_application_created`, and submitted evidence is `verification_evidence_submitted`. An account linked to the organization in the Verification Portal appears as `verification_portal_account_linked`, and its later unlinking appears as `verification_portal_account_unlinked`.

To learn whether a scheduled cancellation was undone, request both types together and compare their order:

```http
GET /v1/compliance/activities?activity_types[]=subscription_cancellation_scheduled&activity_types[]=subscription_resumed
```